A meal-kit delivery startup generates recipe cards with the Claude API. Its backend developer has finished the AWS half of encrypting Claude data under the company's own key and wants the exact click path for the Claude half.

The feature is customer-managed encryption keys (CMEK). As an Organization Admin on Claude Platform, open **Encryption keys** on the Claude Console's Data retention page, then:

1. Click **Add key**.
2. Enter a **Display name**, select **AWS KMS** and click **Continue**.
3. Check that the key policy contains the **Organization ID for the key policy** shown in the dialog.
4. Paste the key ARN into **KMS key ARN** and click **Add**.
5. Click **Verify** next to the key in the **Encryption keys** list.

**Connected** appears if the test passes. Attaching the key to a workspace comes afterward and can't be undone.